**Three commands per environment**

`kubectl delete`, `helm upgrade` and `kubectl rollout restart` make up step 3 of the self-hosted Claude Managed Agents move to Agent Sandbox `v1beta1` on GKE. They delete the warm pools, upgrade the sandbox chart, and restart the dispatcher (which gives each session its sandbox pod) along with any egress gateway. Run them from the top directory of your server's release archive:

```bash
kubectl -n cma delete sandboxwarmpools --all
helm upgrade cma kubernetes/chart --namespace cma -f cma-values.yaml --wait
kubectl -n cma rollout restart deployment
```

Substitute each environment's own namespace, Helm release, values files and `--set` options.